**On-call runbook needs a short checklist for "Claude isn't batching tool calls" on the Messages API. What goes in it?**

Four checks cover the common causes of missing parallel tool calls:

1. **Result formatting.** This is the most common issue. All `tool_result` blocks answering one assistant turn belong in one user message; separate messages teach Claude to avoid parallel calls.
2. **Prompt strength.** Claude 4 and later models call tools in parallel by default when a request benefits, but default prompting might not be sufficient. Add the stronger `<use_parallel_tool_calls>` system prompt.
3. **Measurement.** Average the `tool_use` blocks over responses that contain at least one. Working parallelism gives a value above 1.0.
4. **Dependencies.** Look for calls in a batch that depend on each other, and return `is_error: true` for any that were skipped or failed.